**Don't treat "linked" as "billable" in your onboarding**

An onboarding flow that marks a customer as ready to pay once linking finishes will be wrong for some organizations. One that's billed through the Azure, AWS, or Google Cloud marketplace may be turned away while linking, or it may get through and then have every request billed to it refused. Either way, it can't be charged for Claude API usage in your product. The limitation is part of Linked billing, a beta feature of Claude Platform OAuth.